**Zero of 720 versus 5.83%**

Zero successes in 720 prompt injection attempts was the outcome for three Anthropic models, Claude Sonnet 5, Opus 5, and Fable 5, with Claude Code's classifier-based auto mode switched on. By comparison, 5.83% of the attacks got through against GPT-5.6 Sol under Auto-review, a permission mode in Codex v0.144.5. Prompt injection tries to make an agent deviate from its user's instructions. Anthropic reported these numbers in August 2026 from a test it commissioned from the third party Trajectory Labs.